**Order of operations for a custom tool call awaiting approval in Claude Managed Agents: can I execute first and confirm afterward to save time?**

No, the decision comes first. When `evaluated_permission` on a custom tool call is `ask`, your application sends a `user.tool_confirmation` event that approves or denies it, and runs the tool only if it approved. Pass the tool-use event's ID as `tool_use_id`. With the Python SDK (Managed Agents is in beta):

```python
client.beta.sessions.events.send(
    "sesn_011CZkZAtmR3yMPDzynEDxu7",
    events=[
        {
            "type": "user.tool_confirmation",
            "tool_use_id": "sevt_011CZkZbMpR8aS3Wtv5Yq2Ln",
            "result": "allow",
        },
    ],
)
```

After an approval, execute the tool and send its result. To refuse, set `result` to `"deny"`, optionally explain why in `deny_message`, and leave the tool unrun.